On exit from a Zoom Video SDK session, an iOS app has two things to clean up: the delegates it attached to receive SDK callbacks, and the session resources. Leaving the session and doing this cleanup together form the last stage of the app's lifecycle. The instruction, worded "Cleanup delegates and session resources on exit," is found on the iOS Lifecycle Workflow page in the Video SDK skill of the partner-built Zoom plugin for Claude.